**The six operations of the memory tool in the beta Messages API**

Six operations make up the memory tool's command set in the Claude Platform's beta Messages API: viewing, creating, replacing a string, inserting, deleting and renaming. Which one a given object represents is shown by its `command` field, set to `"view"`, `"create"`, `"str_replace"`, `"insert"`, `"delete"` or `"rename"`. The union type that gathers all six is `BetaMemoryTool20250818Command`. The example below is its delete member.

```json
{
  "command": "delete",
  "path": "notes/old.txt"
}
```